A member of an organization may be unable to see or change its program grants in the Claude Console even though Anthropic has already issued one. Access to grants is restricted by role, and every role but one is excluded from both viewing and managing them. The role that has this access is organization Admin, so a member with a different role needs to go to their admin.